Add Federation Rule Workspace, a beta endpoint of the Claude API, can be called with curl as shown below to enable a workload identity federation rule for a workspace. Despite the variable name `$ANTHROPIC_API_KEY`, the Bearer value must be an OAuth access token with the `org:admin` scope; Admin API keys are not accepted.

```bash
curl https://api.anthropic.com/v1/organizations/federation_rules/$FEDERATION_RULE_ID/workspaces \
    -H 'Content-Type: application/json' \
    -H 'anthropic-version: 2026-10-21' \
    -H "Authorization: Bearer $ANTHROPIC_API_KEY" \
    -d '{
          "workspace_id": "wrkspc_01AbCdEfGhJkLmNpQrStUvWx"
        }'
```